# Who needs what: administrative tasks on Claude Platform on AWS

Administrative work on Claude Platform on AWS is split between the Claude Console and API endpoints. The table shows where each task happens and what it requires.

| Task | Where | Requirement |
| --- | --- | --- |
| Turn on the Compliance API | Claude Console | Admin role and the `UpdateComplianceSettings` IAM action |
| Read the Compliance API's Activity Feed | API | AWS credentials, after the Compliance API is on |
| Use the Safety Cases API (beta) | API | AWS credentials, after the Compliance API is on |
| Register and attach a customer-managed encryption key (CMEK) | Claude Console or the external key endpoints | IAM actions authorize the endpoints |
| Call the Admin API | API | The `anthropic-workspace-id` header is not required |

**Order matters for compliance data.** A script that reads the Activity Feed depends on a Console step. Someone who holds both the role and the IAM action turns the Compliance API on first. Holding just one of the two does not meet the requirement.

**CMEK has two routes.** An administrator can register and attach an AWS KMS key by hand in the Claude Console. A team that automates its setup can use the external key endpoints, with access granted through IAM actions.

**The workspace header depends on the request.** Admin API requests can omit `anthropic-workspace-id`. The exemption does not extend to inference and resource requests. A tool that calls the Admin API and then lists models or uploads a file needs the header for those Models API and Files API calls, and the Messages API and Claude Managed Agents endpoints require it too.